Suppose an online shop collects comments from buyers and wants its software to treat each kind of comment differently. The software needs every comment placed in a category, in a form that code can read. Claude can return that classification as JSON matching a schema that the shop's developer supplies with the request, using a supported model such as `claude-haiku-5-5`. The Claude Platform feature that fits this sorting task, for feedback or other content, is structured outputs.